`openssl s_client` with `-showcerts` shows which certificates an LLM gateway sends, which helps when diagnosing TLS errors in Claude Desktop on third-party (3P). Run it in a terminal on a machine that connects to the gateway directly, replacing `llm-gateway.example.corp` with your gateway's host name:

```bash
openssl s_client -connect llm-gateway.example.corp:443 -servername llm-gateway.example.corp -showcerts </dev/null
```

If the intermediate certificate that issued the gateway's certificate isn't in the output, configure the gateway, or the load balancer in front of it, to send its full certificate chain.